**Twenty years of Vim muscle memory, and I keep typing motions into the Claude Code prompt. Is there a plugin for this?**

No plugin is needed, because Claude Code includes a Vim-style editing mode for the prompt input. You can enable it in either of two ways. Run `/config` and change Editor mode, or set `editorMode` to `"vim"` in `~/.claude/settings.json`:

```json
{
  "editorMode": "vim"
}
```

To turn it off, set Editor mode back to `normal`. The mode covers a subset of Vim's motions and operators, and unlike standard Vim, pressing Enter in INSERT mode submits your prompt.